A document controller faces a deadline on Friday afternoon. The customer's copy of a corrective-action report looks finished, and she asks whether Claude can send it straight over.

The root-cause-capa skill in Anthropic's Claude for Manufacturing plugin does not send it. Nothing customer-facing leaves until the quality owner has reviewed and approved the redaction diff, which is the side-by-side record of every change between the internal 8D problem-solving report and the customer version. The skill calls this step Chain 2's closing approval gate.

What the skill produces is a draft. The redacted pack is prepared in the customer's controlled template and handed to a person. The controller's next step is to get the diff in front of the quality owner. This matches the plugin's README, which says nothing is applied, sent or written to a plant's systems without the user's say-so.